When an MCP tunnel's page in claude.ai lacks a **Connect tokens** section, or displays **Beta token** or a **Beta** badge, the tunnel is a research preview tunnel. Any one of those signs identifies it. The guidance titled "Upgrading from research preview" comes first for such a tunnel, ahead of the Claude Enterprise tunnel removal procedure.